**The `mode` field of a `command` plugin source in Claude Code**

In a Claude Code `marketplace.json` entry, a `command` plugin source runs a shell command that prints the absolute path of a plugin directory. Its `mode` field controls what Claude Code does with that directory. With `copy`, Claude Code copies it. With `link`, Claude Code uses it in place. If you leave `mode` out, Claude Code uses `copy`. Link mode is refused on Windows.

```json
{
  "name": "formatter",
  "source": {
    "source": "command",
    "command": "my-tool claude-plugin-path",
    "mode": "link"
  }
}
```